After writing three test cases for a recipe app's meal-planning instructions, a developer goes looking for the button or command that runs them and reports a score. The instructions are an Agent Skill, a `SKILL.md` file that Claude reads when a task calls for it, and the test cases are evaluations: scenarios that pair a request with expected behavior.

He will not find that command. There is currently no built-in way to run Agent Skill evaluations, and developers can create their own evaluation system.

Building one is worthwhile because evaluations are the source of truth for measuring a Skill's effectiveness. For the meal planner, he runs the scenarios without the Skill to establish a baseline, runs them again with the Skill loaded, and compares both results with the expected behavior.